# Troubleshooting custom connectors and MCP servers in Claude Tag

A custom connector gives Claude Tag access to a service or MCP server that isn't in the built-in connector list. These entries cover four problems that admins meet during setup.

**Claude says it can't use the credential.**
Go to **Organization settings > Claude Tag**, select the **Claude's connectors** tab, and open the connector, which appears under **Custom hosts**. Read its **Access from** table. A status of **Not enabled** means that no allow rule sends the credential yet. Click **Enable** and confirm.

**A teammate submitted the credential through a setup link, and Claude still can't use it.**
Credentials submitted this way wait for an admin. Open **Notifications** or **Home** in admin settings and select the **Requests** tab, where the credential is marked **Approval needed**. Click **Review**, then **Approve**.

**The Add custom connector… option is missing.**
That option is how an admin enters the URL of an MCP server that the **MCP Connector** picker doesn't list. If you don't see it, ask an Owner to add the server for your organization.

**The repository has an `.mcp.json`, but Claude doesn't know about the server.**
This behavior is expected. Claude Tag ignores an `.mcp.json` that is checked into a repository it clones, and it loads the file only as part of an attached plugin. Put the server's declaration in a plugin and attach that plugin where the server should be available. If the server accepts a sign-in or fixed headers, connecting it with the **MCP Connector** credential type avoids the plugin altogether.